**Worked example: interpreting a response that ended in compaction**

This excerpt of a `usage` object from the beta Messages API (`POST /v1/messages`) uses illustrative numbers.

```json
{
  "service_tier": "priority",
  "speed": "standard",
  "server_tool_use": null,
  "inference_geo": null,
  "iterations": [
    {"type": "message", "model": null, "input_tokens": 1200,
     "output_tokens": 900, "cache_creation": null,
     "cache_creation_input_tokens": 0, "cache_read_input_tokens": 151000},
    {"type": "compaction", "input_tokens": 3000,
     "output_tokens": 1500, "cache_creation": null,
     "cache_creation_input_tokens": 0, "cache_read_input_tokens": 0}
  ]
}
```

**How the request ran.** It used the priority tier (the alternatives are `"standard"` and `"batch"`) in standard speed mode (the alternative is `"fast"`). `server_tool_use` counts server tool requests, and `inference_geo` names the geographic region where inference was performed. Both are null here, and tier and speed may be null too.

**The iterations.** Each entry is one sampling iteration, identified by a `type` of `message`, `compaction`, `advisor_message` or `fallback_message`. Both entries carry the same five token and cache fields. Only the first has `model`, which is nullable on `message` entries, also present on `advisor_message` and `fallback_message`, and missing from `compaction`.

**The small numbers at the end.** The 3,000 input and 1,500 output tokens belong to the compaction operation, the server-side request that summarizes the context being closed. They say nothing about that context's size, since closing a context of about 200k tokens can report just a few thousand. Being last does not make this entry a basis for context window size.

**What can be concluded.** With the default input-token trigger of 150,000 tokens left unconfigured, the closed context had reached at least 150,000 tokens. The final iteration's output and tool results may have carried it higher.